**Extending Code retention to SSH and WSL sessions**

Claude Desktop on 3P normally spares SSH and WSL Code sessions from idle deletion. An administrator can include them, in which case they are removed for good after the `codeSessionRetentionDays` period, which has to be set, plus 7 more idle days. Expired ones are deleted immediately, and idle Claude Code on SSH hosts may be ended. Host and WSL files are untouched, transcripts among them; where the host has no transcript, the conversation is gone. The boolean that does this, from version 18.19841.0, is `codeSessionRetentionIncludeSshAndWsl`.